The **Review runs** setting, which controls when Claude Code Review reviews a repository's pull requests, is changed on the Claude Ship page in Organization settings on claude.ai. An Owner or Claude Ship admin clicks **Edit** on the repository's row in the **Repositories** table and selects an option, and it saves as soon as it is selected. The table's **Code review** column then displays the choice in short form: Once per PR, Every push, or Manual.